**Features that can wait for the next request**

Within a single Claude API request, an agent cannot count on every feature continuing to run after a tool call goes wrong. If a strict call (under `strict: true`, the strict tool use setting) departs from its schema or names a client tool that is not in the request, two features may stay idle until the following request. They are compaction at a token threshold and tool result clearing.